A logistics company connects its shipment-tracking MCP servers to Claude through an MCP tunnel in Claude Enterprise. After a suspected leak, an Owner (Owner or Primary Owner) opens the tunnel's page from **Organization settings > Tunnels** in claude.ai, sees a **Beta** badge, and wonders whether that settles which procedure to run.

It doesn't. For a research preview tunnel, choose the response by the banner or token on the page, not the badge. A page that says "Use connect tokens for this tunnel" or shows a **Beta token** has its own response with three cases:

1. The Beta token could be exposed.
2. A Tunnels API key, cluster, host, or Owner's account could be exposed.
3. Anything else could be exposed.

Follow every case that applies. If the logistics team exposed both the Beta token and a host, handling only the token leaves the second case undone.